**Trigger placement in the Claude Cookbook's combined demo**

The clearing trigger (200,000 tokens) and compaction trigger (180,000 tokens) in the Claude Cookbook's combined demo of March 20, 2026 were both set above the roughly 167K tokens that the first batch of file reads produced. Neither Claude API edit fired during batch 1, so context growth tracked the baseline run. Batch 2 pushed context to about 330K. Tool-result clearing acted first, dropping the earliest file reads, and compaction then summarized what remained.

```python
COMBO_CLEARING_TRIGGER = 200_000
COMBO_COMPACTION_TRIGGER = 180_000
```

This Python tuning was for demonstration; production thresholds depend on an agent's context-growth pattern.